**Reference: Tools and Data in Moody's Credit MCP**

Moody's Credit MCP appears on the Claude marketplace under the tagline "Risk insights, analytics, and decision intelligence." Its page, claude.com/marketplace/plugins/moodys-analytics, lets a user add it to Claude and lists both its tools and its data.

**Tools.** The listing names 15 tools. Sorted by the verb that begins each name, they fall into three groups.

One tool name begins with "find":

```
findEntity
```

Ten tool names begin with "getEntity":

```
getEntityPeers
getEntityCreditOpinionSummary
getEntityCreditOpinionOutlook
getEntityCreditUpgradeDowngradeFactors
getEntitySectorOutlook
getEntityCountryProfile
getEntityRatings
getEntitySwot
getEntityEsg
getEntityScorecard
```

Four tool names begin with "search":

```
searchAllDocuments
searchEntityDocuments
searchEntityEarningsCall
searchNews
```

Only two of the 15 names, `searchAllDocuments` and `searchNews`, lack the word "Entity."

**Data.** The listing says that the data in Moody's Credit MCP includes eight categories. Three of them describe entities themselves: global entity firmographics and identifiers, entity hierarchies and ownership structures, and detailed global entity financials. Two concern ratings and default: Moody's Ratings credit ratings and research, and expected default frequency. The remaining three are economic data and research, news and media, and annual reports.

The groupings on this page are a study aid. On the marketplace page, the tools appear as a single list of names and the data categories appear as a separate list.